**I pull our usage with a script through the Analytics API and want to sanity-check the totals in the portal. Which screen should agree with it?**

Compare against the **Breakdown** tab (beta) of the **Analytics** page in the Claude government organization admin portal. For the same days, its totals match the Analytics API, which is the interface for reading usage and estimated cost from a script. Don't expect **Overview** to serve as the check, because its totals can differ from both **Breakdown** and the API. To line up the comparison, set **First day** and **Last day** to the days your script requested, in a range of up to 31 days. Remember that **Breakdown** counts UTC days and runs one to two hours behind.